**Limits of `bashEditDiff`**

`bashEditDiff`, the list of files changed by a Bash command that Claude Code passes to `PostToolUse` hooks in `tool_response` (v2.1.269 or later), is best effort and in public beta. Claude Code can miss a change, include a file that another process changed at the same time, or stop at its size limits. The field shape may also change. Use the list to find what to review, not to enforce a policy.